**Q: My head-of-research session is sitting at `requires_action` after I asked about some tickers. What's it waiting for?**

It is waiting on your server. In Act 5 of the research-desk workshop (Claude Managed Agents, in Anthropic's cwc-workshops repository), the head calls its custom tool `dispatch_analysts`, and its event stream delivers an `agent.custom_tool_use` event. The stub `TODO(workshop-7)` in `src/lib/orchestrator.ts` has to handle that event: run the analysts, then send the compiled scorecards back as a `user.custom_tool_result`, matched by the tool-use event's id. Until that result is sent, the session stays idle at `requires_action`. After filling in the stub, restart `npm run dev`, because the orchestrator is a long-lived in-process watcher.